Microsoft Foundry (hosted on Azure) lists seven models for Resumable Messages: Claude Opus 5.5, Claude Opus 5, Claude Opus 4.8, Claude Sonnet 5.6, Claude Sonnet 5.5, Claude Sonnet 5 and Claude Haiku 5.5. The feature is in beta on the Messages API, where it lets one assistant turn run over several requests with a resumption token. Claude Fable and Claude Mythos models aren't on the list for this offering.